**Q: Curious about a footnote I keep seeing. Why would the newer Claude web search tool versions be treated differently for data retention than the original one?**

The difference comes from dynamic filtering, where Claude writes and runs code to filter search results before they enter the context window. `web_search_20260209` introduced it, and later versions such as `web_search_20260318` use it too. Because of that feature, these versions are by default not eligible for Legacy ZDR, EFS ZDR (ZDR stands for zero data retention) or HIPAA readiness. The basic `web_search_20250305` tool has no dynamic filtering.

You can switch dynamic filtering off. Put this property on the web search tool definition in your Messages API request:

```json
"allowed_callers": ["direct"]
```

Zero data retention eligibility for web search also carries restrictions for Covered Models.